# Reference card: reasons the server ends a script or closes a call

Scripts in a Claude Managed Agents session with async tools (beta, header `managed-agents-2026-04-01`) don't always finish by themselves. This card lists several server-side endings, grouped by trigger. An MCP Task is a long-running call that an MCP server handles under the MCP Tasks extension, and a run's thread is a thread that belongs to a workflow run.

| Trigger | Effect |
| --- | --- |
| At the session budget cap, a script makes a new call | The call doesn't run, and the script gets an error. |
| The same script makes another call after that error | The script ends once its open calls have results. |
| At the cap, a thread's only running calls are MCP Tasks | The tasks are canceled, their scripts end, and those scripts' open calls close, even ones waiting on you. |
| A run's thread meets a stop other than the budget | The thread fails, its scripts end, and its open calls close, even ones waiting on you. |
| The server accepts a run thread's result | The thread's scripts end and their calls close. |

In other respects, a run's thread follows the rules for a subagent's thread. Once the server has archived a run's thread, a result that you send for one of its closed calls can return 400.

MCP Tasks add a second question: does the MCP server learn that it should stop? Anthropic's server normally checks a task's status until it ends. It sends a cancel request when it ends the script (at an interrupt, for instance) or when the task asks for input that a session can't give. It sends none when the call reaches its time limit, when the MCP server rejects a status check, or when checks keep failing. The call gets an error result, and the remote work might still complete.